**Q: A colleague says Claude Code gives you a URL and a code to paste when the login port won't open. Mine just quits with this. What's different?**

```text
Failed to start OAuth callback server: Failed to start server. Is port 0 in use?
```

The difference is the version. Before Claude Code v2.1.305, the sign-in stopped as soon as the local port for the browser's sign-in result couldn't be opened, and it showed no URL to sign in at. Your message is an example of what those versions printed.

On a version older than v2.1.305, update Claude Code and sign in again. Alternatively, skip the browser and sign in with a token or API key, set through `CLAUDE_CODE_OAUTH_TOKEN` or `ANTHROPIC_API_KEY`.